# Decision guide: a recursive tool schema and programmatic tool calling

Programmatic tool calling on the Claude API has Claude write code that invokes your tools in a code execution container, using code execution tool version `code_execution_20260120` or later. A tool opts in by listing that version in `allowed_callers`. Custom tools whose `input_schema` contains a recursive `$ref`, meaning a reference cycle such as a schema pointing back to itself, cannot opt in. Trying it makes the request fail with a `400 invalid_request_error` whose message includes `Circular $ref detected`. Direct tool calling accepts the same schema, which leaves three options.

**Keep the schema unchanged if the tool need not be called from code.** Omit `allowed_callers`, or write it explicitly:

```json
{ "allowed_callers": ["direct"] }
```

The remaining tools in the request are still free to use programmatic calling.

**Unroll the recursion if the tool must be callable from code and you want the first levels spelled out.** Write the nested structure out to a fixed depth with no cycle. Use the `description` of the innermost level to explain any nesting beyond it.

**Replace the recursive property if a description of the shape is enough.** Swap it for a plain object, as in this property definition:

```json
{
  "type": "object",
  "description": "A nested comment with the same shape as its parent: a text string and an optional reply object."
}
```

Both cycle-removing options allow the code execution version to go into `allowed_callers`.

While editing the definition, check one more field. If the tool carries `strict: true` for structured outputs, removing the cycle is not sufficient, because strict tools are unsupported with programmatic calling.